# Worked example: a GitHub Actions job that calls the Claude API without a stored key

A nightly GitHub Actions job currently reads a workspace API key from CI. The team moves it to Workload Identity Federation, which requires three resources in the Claude Console before the job can authenticate.

**The service account (`svac_...`).** The team creates a non-human identity for the job. This shifts the model of access: the old workspace API key was a credential and nothing more, while the service account is a named identity that has credentials. Later, the team can more easily audit which workloads acted as which service account.

**The federation issuer (`fdis_...`).** Registering an issuer tells Anthropic that JWTs signed by a given OpenID Connect (OIDC) provider may assert workload identity for the organization. It takes two settings. The first is the issuer URL, which must equal the `iss` claim in the provider's JWTs. For this job it is:

```
https://token.actions.githubusercontent.com
```

An EKS cluster would instead use a value shaped like `https://oidc.eks.us-west-2.amazonaws.com/id/EXAMPLE`. The second setting is the JWKS source, which determines how Anthropic obtains the public keys for signature checks.

**The federation rule (`fdrl_...`).** The rule ties the other two together. Filling in the general statement "tokens signed by issuer X, with claims that look like Y, may act as service account Z" gives: tokens signed by GitHub Actions, with claims identifying the nightly job, may act as the job's service account.

**At run time.** The job obtains a signed JWT from GitHub Actions and presents it. Anthropic validates it against the trust configuration from the Console and issues a short-lived access token bound to the service account. The job calls the Claude API with that token.